A difficulty rating or an author's note about a test case has no dedicated field in hillclimb state schema v2, the `state.json` format behind the claude-api skill's eval report. Data of that sort goes into a free-form sidecar object on the case, which accepts arbitrary keys and values and can be left out entirely. On the `Example` type, that object is named `meta`.

```json
"meta": { "difficulty": 3, "note": "added in round two" }
```